**Q: If I bring a solution I already like to the brainstorm command in Anthropic's Product Management plugin, what would a session look like?**

The plugin's README gives an illustrative workflow. A user types `/brainstorm Should we add AI-powered search to our product?`, and the command does not accept the solution straight away. It asks: "Before we jump to AI search — what problem are your users hitting with search today?"

The user reports that support tickets about "can't find X" are the #2 category. The command calls this a discovery problem, not necessarily a search technology problem. It then generates 5 distinct approaches, ranging from better taxonomy to AI search to guided navigation. Finally, it challenges assumptions and suggests the cheapest experiment to test the riskiest one.